When Claude itself fetches a file through a connector, sends one out that way, or moves one from a linked computer, the organization's AI security server may get no chance to allow or deny it. Meeting content, files from email, Discord, Slack or Microsoft Teams, and text that syncs from a source like Google Drive are in the same position. None of this is uploaded by a member on claude.ai, so it isn't checked, or isn't always checked, by Inference hooks file checks (Claude Enterprise, beta).